**Since agents can only be archived, I take it nothing in Claude Managed Agents has both archive and delete?**

Five resources have both. In Managed Agents (beta), Environments, Sessions, Vaults, Credentials and Memory Stores each offer an `archive` method and a `delete` method, so for these you choose which one to call. Under `client.beta` in Python, the pairs are:

```
environments.archive        / environments.delete
sessions.archive            / sessions.delete
vaults.archive              / vaults.delete
vaults.credentials.archive  / vaults.credentials.delete
memory_stores.archive       / memory_stores.delete
```

Go uses the capitalized names, such as `Sessions.Archive` and `Sessions.Delete`. The archive-only rule you noticed covers agents and Session Threads and doesn't extend to these five.